**Q: New here, sorry if this is obvious. If a Claude API feature is only "Yes (qualified)" for ZDR, are my prompts being saved for a little while?**

No. In Anthropic's feature eligibility tables, which cover zero data retention (ZDR) and HIPAA readiness, "Yes (qualified)" means that your prompts and Claude's outputs are not stored. What is kept is a bounded technical artifact that the feature needs in order to function, and it's retained only briefly. The table's Details column names the artifact for each feature.

Anthropic's general retention commitments govern these features. Only what is technically necessary is retained, it's purged on the shortest practical time to live, and it's never used for model training without your express permission.